Someone chatting with Claude Haiku 5.5 on claude.ai or in one of the Claude apps might wonder what instructions the model runs with there. Anthropic makes that text available to read. Look in the Claude Platform release notes, under system prompts, for the entry on Claude Haiku 5.5. The published item is the system prompt that the model uses on claude.ai and the Claude apps.